**Why a remote server in `claude_desktop_config.json` does nothing**

Remote MCP servers that are written into `claude_desktop_config.json` are ignored, so editing that file will not connect one. A user of Claude Desktop or Claude.ai instead opens Settings, goes to Connectors and chooses Add custom connector. The warning and the correct route both come from `remote-http-scaffold.md`, the reference on remote streamable-HTTP servers in the `build-mcp-server` skill of Anthropic's `mcp-server-dev` plugin.